**Where to put the stopwatch in a conversation**

A newsroom's fact-checking agent on the Claude API works against deadlines. To keep it aware of time, the developer regenerates the system prompt before every request with a line such as "Elapsed: 4 minutes" spliced in.

Showing Claude the elapsed time is a reasonable lever when wall-clock time matters, but this placement is wrong. The clock should never be delivered by rewriting `system`, the request's system prompt. It belongs in a new message appended after the newest user message. On models that accept a mid-conversation system message, meaning a system message placed within the conversation, that is the form the appended clock takes.

The fix is to leave `system` unchanged across requests and add each time reading as a fresh message after the latest user message. In Anthropic's published runs, showing the clock cut time and cost for a small score cost, so the newsroom should validate it.